An "About our AI" page is the last item left before a genealogy research app ships. The app uses Claude Sonnet 5.6 to summarize family records, and its developer wants two outbound links: one for curious users asking how the model was tested for safety, and one for those who want to see how Anthropic introduced it. So far the draft links to third-party blog posts.

Anthropic publishes both documents itself. The system card holds the safety evaluations and deployment decisions for Claude Sonnet 5.6 (`claude-sonnet-5-6`), and it is at https://www.anthropic.com/document/claude-opus-5-6-sonnet-5-6-system-card. That link answers the safety question. The launch post on anthropic.com is a separate page, https://www.anthropic.com/claude-opus-5-6-and-sonnet-5-6, and suits the second link. If the page also mentions a date, the model was released on December 21, 2026.